While reading a review memo on a staffing supplier's contract, a contracts manager wants to tell apart clauses that are absent, clauses that are merely soft, and clauses her team cannot live with.

The vendor-agreement-review skill in Anthropic's commercial-legal plugin gives each finding a Gap line for this purpose. In Step 3, where each contract term is compared with the team's playbook of standard and fallback positions, Claude is told to classify every deviation as one of five types:

```markdown
**Gap:** [Missing term | Weaker than standard | Weaker than fallback | Non-standard structure | Unacceptable]
```

The five are Missing term, Weaker than standard, Weaker than fallback, Non-standard structure and Unacceptable. The label sits directly below the quoted playbook position and the exact contract quote, and above the legal-risk and business-friction ratings.